**Q: We fixed our collector yesterday and spans seem to be flowing again, but the telemetry destination in Terraform still shows the old timeout message. How am I supposed to know whether it recovered?**

Compare two timestamps. In `delivery_health.traces` on the `anthropic_telemetry_destination` resource of the Anthropic Terraform provider, a later successful delivery doesn't clear `last_error` or `last_error_at`, so an old `timeout` message can remain after the problem is gone. Those two fields always change together, which means `last_error_at` is always the time of the failure that `last_error` describes.

Set that time against `last_success_at`, the time of the most recent successful delivery. If `last_success_at` is later than `last_error_at`, a delivery has succeeded since that failure.